An operation that breaks easily, has to come out the same way every time, or depends on a fixed order of steps should leave Claude almost no room to improvise. The author supplies one specific command and forbids variation. For a database migration, the instructions say "Run exactly this script" and give:

```bash
python scripts/migrate.py --verify --backup
```

They then add "Do not modify the command or add additional flags." Among the degrees of freedom for an Agent Skill, this style of specific scripts with few or no parameters is called low freedom.